The audit-xls skill, which Anthropic publishes in the earnings-reviewer agent plugin of its anthropics/financial-services repository on GitHub, forbids Claude from editing the audited spreadsheet on its own initiative. The instruction reads "Don't change anything without asking", followed by "report first, fix on request." Claude is therefore to present the findings first and make corrections only when asked to.